Analytics & Search Console Skills is a plugin from Automations.app that appears in the Claude plugin marketplace. It provides 20 practical skills for working with two Google tools: Google Analytics 4, usually shortened to GA4, and Google Search Console. According to its listing, the skills cover setting up tracking, building reports, working with data from the official APIs or from exports, and diagnosing measures such as bounce rate.